An application that extracts a person record from text may stream Claude's structured reply in PHP and then want an object, not a JSON string. After `MessageAccumulator` from Anthropic's PHP SDK has built the final message, `parsedOutput()` offers only `null`, so the conversion happens in two moves. The JSON in the text block is decoded to an associative array, and the array is handed to the `StructuredOutputModel` class through its `fromArray` method:

```php
// $block: the text block of the accumulated message
$data = json_decode($block->text, true);
$person = Person::fromArray($data);
```